**`redacted_thinking` blocks (Claude Messages API)**

`redacted_thinking` is a content block type that the Claude Messages API returns when portions of the model's thinking were safety-redacted. The block has a `data` string holding its contents. That field is opaque and encrypted, and it has no readable content, so there is nothing in it to display or parse. When continuing a multi-turn conversation, pass `redacted_thinking` blocks back to the API unchanged.